**How to prepare a Claude Code self-hosted runner for version 2.1.339**

Claude Code 2.1.339 (December 7, 2026) included two breaking changes for the self-hosted runner, along with several smaller ones. The breaking changes call for work before you update, so follow the steps in order.

1. **Check for `--trust-workspace false`.** Its behavior changed in a breaking way. If your runner uses it, put everything sessions need into the host's `settings.json`: the allow rules, the folders written as full paths, the sandbox hosts and the model.

2. **Review config mounted from Kubernetes.** The second breaking change was to how the runner reads config mounted read-only from a ConfigMap or Secret. Go through that config's settings, rules, hooks and `env`.

3. **Set the mode for mounted hook scripts.** With Kubernetes-mounted config, hook scripts need this:

```yaml
defaultMode: 0755
```

4. **Adjust any link or copy step.** A step that links or copies the mounted config into sessions should add only the files that are absent.

5. **Extend the wrapper script's variable list.** If a wrapper script passes on a fixed list of variables, that list needs these three names:

```
SESSION_INGRESS_URL
CLAUDE_RUNNER_API_BASE_URL
CLAUDE_CODE_RUNNER_FORWARDER_ORIGIN
```

6. **List HTTP hook hosts.** The release changed how HTTP hooks are sent when the runner uses `--proxy-authorization-*` and the Bash sandbox is on. Add each hook's host to `sandbox.network.allowedDomains`. The same advice applies away from the runner, for Claude Code behind a company proxy with the Bash sandbox on.

7. **Update the runner** once these steps are done.